**I need Claude to emit one enormous generated source file. What do I set in C# to allow 128k tokens, and can I use an ordinary blocking call?**

Set `MaxTokens = 128000` on a request to `client.Messages`, and send it through the Anthropic C# SDK's streaming path instead of waiting on a single non-streaming response. The parameters look like this:

```csharp
var parameters = new MessageCreateParams {
    Model = "claude-opus-5-6",
    MaxTokens = 128000,
    Messages = [new UserMessageParam { Content = "Generate the full parser module." }],
};
```

Use the `MessageCreateParams` from `Anthropic.Models.Messages`, the non-beta namespace that matches `client.Messages`. On Claude 4+ models, 128k output is native, so the request needs no `output-128k-*` beta header.